**Which allowance pays for API-triggered Claude Code sessions**

A session that a person runs interactively in Claude Code and a session that a CI pipeline starts by firing a routine count against one pool: the Claude Code subscription usage on claude.ai. Claude Platform usage is not what gets billed for the automated run. This applies to sessions launched through the experimental routine fire endpoint, available on Pro, Max, Ultra, Team, and Enterprise plans with Claude Code on the web enabled. A routine is a saved prompt, repositories and connectors that can run unattended.